**Decision guide: which monitoring tool to use under Claude's unified HIPAA configuration**

Claude Enterprise organizations on the unified HIPAA configuration have three ways to monitor activity. They differ in what they record and in whether the Business Associate Agreement (BAA) with Anthropic covers the data.

**You need to read chats or sessions: use the Compliance API.** It reads chat activity, and local Claude Code and Cowork sessions for up to 30 days, or for your organization's retention period if that is shorter. It also reads cloud sessions. Two conditions matter. The API must be on for your organization, and it does not capture Claude Code sessions while you have zero data retention (ZDR) for Claude Code. The BAA covers the Compliance API for chat, local session, and cloud session records.

**You need a record of administrative changes: use audit logs.** They record events such as applying the unified HIPAA configuration. Session content is not in them, so they cannot show what a member asked Claude.

**You need local events in your own tools: use OpenTelemetry.** It sends events from local Claude Code and Cowork to tools that your organization runs. The exported data is not covered by the BAA. Cowork events also carry prompts, responses, and tool inputs by default, and these may contain protected health information (PHI). Your IT team can turn that content off on each computer.

| Question | Tool |
|---|---|
| What happened in a cloud session? | Compliance API |
| Was the configuration applied? | Audit logs |
| How do local events reach our own tools? | OpenTelemetry |